**Q: Our PRs change a lot after they're opened. I'd like Claude to keep re-checking as we push fixes. Is there a setting for that, and what's the downside?**

Set the repository's trigger in Code Review for Claude Code to "After every push." A review then runs on every push to the PR branch, so new issues get caught as the PR evolves. When you fix something that was flagged earlier, Claude resolves that thread automatically. The downside is cost: this trigger runs the most reviews and is the most expensive of the three. Code Review is billed through usage credits on Team and Enterprise plans and isn't available with zero data retention enabled.